Claude Code is an agentic coding tool for delegating coding tasks to Claude. The Claude Agent SDK is for building agents that run in a process you operate. Claude Managed Agents runs agents in Anthropic's managed infrastructure. All three are Anthropic's higher-level agent products, supplying the agent loop, tool execution, and runtime on top of what direct Claude API calls offer.